`client.organization.telemetry_destinations.test` is the Anthropic Python SDK method that tests one of an organization's telemetry destinations. Its only argument is `destination_id`, the identifier of the destination being tested, and its signature has no `**params`. The method sends POST /v1/organizations/telemetry_destinations/{destination_id}/test and returns a `TelemetryDestinationTestResponse`. In this snippet, `client` is the SDK client.

```python
result = client.organization.telemetry_destinations.test(destination_id)
# returns TelemetryDestinationTestResponse
```